**Pairing session: porting an agent definition from Python dictionaries to Go**

Two engineers are moving a Claude Managed Agents (beta) configuration from the Python SDK to the Go SDK. The agent uses the built-in toolset, `agent_toolset_20260401`, plus an older custom tool named `ant__lookup` that their application runs.

**Dana:** In Python I wrote each `configs` entry as a dictionary, like `{"name": "web_fetch", "enabled": True}`. What do I put in `Configs` in Go?

**Ravi:** The SDK types an entry as a union, one member per built-in tool, and `Type` tells the members apart. In an SDK that takes typed values instead of plain dictionaries or hashes, the elements of `Configs` are that union. You build the web fetch entry from the web fetch member type, the bash entry from the bash member type, and so on.

**Dana:** We also wanted to keep the agent on a few documentation sites.

**Ravi:** That belongs in the same entries. `web_search` and `web_fetch` accept domain lists, a cap on fetched content and a search location. You can control which sites they reach, limit what is fetched and localize search results. Neither tool is available on Amazon Bedrock.

**Dana:** Then I'll update the existing agent and deal with `ant__lookup` later.

**Ravi:** It can't wait. An existing tool may have a name starting with `ant__`, but the agent then accepts an update only if the update sends `Tools` (`tools` outside C# and Go) without that name. Rename or remove it in this update.